Code Review is a Claude Code integration that reviews every pull request (PR) automatically. Its purpose is catching bugs before human review. It belongs to the set of integrations that let Claude work with services outside your codebase, alongside Chrome, GitHub Actions, GitLab CI/CD, and Claude Tag.